Starting a session from Python for an agent that was built visually takes one call. The developer copies the agent ID and environment ID from the Claude Console and passes them in, here with "My first session" as the title:

```python
session = client.beta.sessions.create(
    agent="agent_01J8XkN5uT3vHpLqRfWdY2",
    environment_id="env_01K2mPsT7hNwR4jXuLvCqD8",
    title="My first session",
)
```

Note the parameter names: the agent ID is passed as `agent`, while the environment ID is passed as `environment_id`. The method is `client.beta.sessions.create`, called on the Python SDK `client`, and it belongs to Claude Managed Agents, which is in beta.